**`"adaptive"` as the replacement for `"enabled"`**

`"adaptive"` is the thinking type to send when a conversation moves from a model whose requests set `"enabled"` to a Claude model with preserved thinking, such as Claude Opus 5.5 or Claude Haiku 5.5.

```text
thinking: {"type": "adaptive"}
```

These models answer `thinking: {"type": "enabled"}` with a 400 error. Omitting `thinking` also gives adaptive thinking on them. If your requests use `"disabled"` or `"between_tools"`, confirm that the new model accepts that type.